Someone on Hana's team pasted their Zoom app's confidential credential into a shared chat by mistake. As the developer who owns the app, she wants to replace it through a request instead of leaving the old value in place.

That credential is the app's client secret, and the Zoom Marketplace API has an operation for rotating it. The Zoom plugin in Anthropic's `knowledge-work-plugins` repository lists it under the App tag with the summary "Rotate client secret" and the operation ID `RotateClientSecret`. It is a POST to a path that names the app:

```
POST https://api.zoom.us/v2/marketplace/apps/{appId}/rotate_client_secret
```

Hana replaces `{appId}` with her app's ID. The plugin's reference does not list scopes in its tables; it says they are defined per operation and should be checked on the Zoom API Hub operation page before implementation.